`view` is an optional query parameter, of type `BetaManagedAgentsMemoryView`, in the beta memory store API of the Claude API on Amazon Bedrock. It decides whether a `memory` or `memory_version` in the response includes its `content`. The default depends on the operation: `full` for retrieve operations, and `basic` for list, create and update operations. An update can ask for the content explicitly:

```
POST /anthropic/v1/memory_stores/{memory_store_id}/memories/{memory_id}?view=full
```